`rewindFiles()` in the TypeScript Claude Agent SDK and `rewind_files()` in the Python SDK restore files on disk to the state they had at a checkpoint. Their effect ends there: they do not rewind the conversation. After the call, the conversation history and context are intact, including the messages that came after the checkpoint, while the tracked files have gone back to their earlier content.